**Why a controller upgrade touches the sandbox boundary**

Every sandbox pod in a Kubernetes cluster, whichever namespace it sits in, is created by one component: the Agent Sandbox controller. For self-hosted Claude Managed Agents sandboxes, moving that component to another version should be handled as altering the sandbox boundary itself. The upstream v1.0.1 release, and the add-on that ships with GKE 1.35, 1.36 and 1.37, are the versions stated to work with the Helm chart `cma-sandboxes`.